A language-tutoring app has a Java release script that revises the tutor's instructions and then writes a line to the release log. The script's author works out the revision label herself from a counter in a text file, and the counter has drifted out of step with the real configuration.

The tutor is built on Claude Managed Agents (beta), where an agent is a versioned object and an update that changes it creates a new version. The counter isn't needed, because in the Java SDK `client.beta().agents().update(...)` returns the updated agent, and calling `.version()` on that object gives the new version:

```java
import com.anthropic.models.beta.agents.AgentUpdateParams;

var updatedAgent = client.beta().agents().update(agent.id(), AgentUpdateParams.builder()
    .version(agent.version())
    .system("You are a patient Spanish tutor.")
    .build());
System.out.println("New version: " + updatedAgent.version());
```

In this code, `agent.version()` is the current version sent in, and `updatedAgent.version()` is the value for the log.